**Adding context to prompts in the Claude Agent SDK**

Sometimes an application wants to supply extra context along with the prompts that go to its agent. The Claude Agent SDK handles this with a hook, a callback that runs in your application at a defined point of the agent loop. The relevant point is the moment a prompt is sent, and the event that marks it is `UserPromptSubmit`. Agents written in Python can use it, and so can agents written in TypeScript.